# Worked Example: Repairing One Prospect Row

The lead-finder skill in Anthropic's Small Business plugin produces prospect lists, and its guidance to Claude shows how a single row can go wrong. Consider these two fields:

```
Contact: dana.whitfield@ridgelinepg.com
Why now: Likely expanding based on industry trends
```

**Problem 1: the address.** It was constructed from a naming pattern and presented as fact. The skill calls a fabricated email address its most damaging failure. Sending to guessed addresses at volume gets the owner's sending domain flagged, their real customer email suffers for months, and they will not trace the harm to a prospect list from six weeks earlier.

The repair keeps the address but states how it was obtained:

```
Contact: Dana Whitfield, Facilities Director
Route:   dana.whitfield@ridgelinepg.com
Confidence: inferred — pattern-matched from two other addresses at this
            company, not verified
```

The label matters because the downstream outreach step handles inferred addresses differently, which it can do only when the confidence level is honest.

**Problem 2: the signal.** The "Why now" field holds the buying signal, the event that gives the owner a reason to call at this moment. "Likely expanding" is a guess. The owner opens the call with the signal, so a wrong one ends the call immediately and costs the owner's trust in every row on the list.

Two repairs are acceptable. If a specific event turns up, Claude is to state it along with where it was found:

```
Why now: Filed a permit for a 7th building on Mar 14 (county records)
```

If nothing turns up, the field says so:

```
Why now: No specific trigger found — strong fit, cold approach
```

The skill's rule reads: "A row with no signal is fine. A row with a fictional one is not."